# How to page through everyone who asked for a connector

This procedure collects all requests that current members made for one directory connector, using the List Connector Request Requesters endpoint of the Claude API. The endpoint belongs to the beta Connectors API, which only Claude Enterprise organizations can call; it is unavailable to Claude Platform (Claude Console) organizations and to those with HIPAA readiness enabled. One accepted credential is an Admin API key with the `read:connectors` or `read:org_audit` scope.

**1. Request the first page.** Omitting the beta header yields a `404`.

```bash
curl "https://api.anthropic.com/v1/organizations/connector_requests/$DIRECTORY_CONNECTOR_ID/requesters" \
    -H 'anthropic-version: 2026-10-21' \
    -H 'anthropic-beta: ce-connectors-2026-09-16' \
    -H "Authorization: Bearer $ANTHROPIC_API_KEY"
```

**2. Read `data`.** The body has just two top-level members, the `data` array and the `next_page` token. For each entry, `actor` tells you who asked. It is an object whose `type` is `user_actor`, with that member's `user_id`, `name` and `email_address`.

**3. Send the token back as `page`.** Copy the `next_page` string unchanged, since it is an opaque cursor, and supply it in the `page` query parameter:

```bash
curl -G "https://api.anthropic.com/v1/organizations/connector_requests/$DIRECTORY_CONNECTOR_ID/requesters" \
    --data-urlencode "page=$NEXT_PAGE" \
    -H 'anthropic-version: 2026-10-21' \
    -H 'anthropic-beta: ce-connectors-2026-09-16' \
    -H "Authorization: Bearer $ANTHROPIC_API_KEY"
```

**4. Repeat** while `next_page` is a string rather than null. Pages hold 20 entries by default, and `limit` raises that to at most 100.

A member who asked again after a decision appears once per request, so count distinct `actor.user_id` values when you want people rather than requests.